**`limits.max_request_header_bytes`**

`limits.max_request_header_bytes` is an optional key in the Claude apps gateway's `gateway.yaml`, unset by default. It lowers the gateway's limit on the total size of a request's headers, which is otherwise 256 KiB. The key works in one direction only: a value above 256 KiB has no effect. When a request's headers exceed the limit in force, the gateway returns `431`.